`Output preference` is a stored setting in the `## Business context` block that the content-strategy skill checks before delivering its 30-day content brief. The skill, part of Anthropic's Small Business plugin in the anthropics/knowledge-work-plugins repository, tells Claude to deliver the brief in the form this preference names and never to default to a markdown file. The rule comes from the plugin's shared style guide, `shared/artifact-style.md`.